# Timeline: Claude Code from July 18 to August 5, 2025

**July 18, version 1.0.53.** Files referenced by @-mention in a prompt were now truncated at 2000 lines instead of 100.

**July 23, versions 1.0.58 and 1.0.59.** The first of these added PDF reading. The second concerned hooks, the commands that Claude Code runs on session events: PermissionDecision, including "ask", was exposed to them, and the UserPromptSubmit hook began supporting `additionalContext` in advanced JSON output.

**July 24, version 1.0.60.** Users could create custom subagents for specialized tasks by running `/agents`.

**July 28, version 1.0.62.** The @-mention gained a further use. With typeahead support, `@<your-custom-agent>` invoked a custom agent.

**July 30, version 1.0.64.** Three changes shipped together. Agents gained model customization, so a user could name the model an agent should use. Hook JSON output received the `systemMessage` field for displaying warnings and context. Hidden files joined file search and @-mention suggestions.

**August 4, version 1.0.68.** On Windows, permission checks improved for allow / deny tools and project trust. The release carried a warning: the change might create a new project entry in `.claude.json`, and merging the history field was a manual step for anyone who wanted it.

**August 5, version 1.0.69.** Claude Code upgraded Opus to version 4.1.

Subagent support came in three steps within one week: creation on July 24, invocation by @-mention on July 28, and model selection on July 30.